**One Terraform codebase, two jobs: our Claude Console setup and Claude Tag. Is a single provider block enough?**

You'll need two. A Claude Console organization and a Claude Enterprise organization are separate organizations, and the Claude Tag API, which is in beta, is available to Claude Enterprise organizations only.

The Anthropic Terraform provider covers this case with its multiple identities feature: you write one provider block for each organization. The block for Claude Tag takes the Claude Enterprise organization's ID in `organization_id` and needs an Enterprise Admin API key for that organization. The other block is for the Claude Console organization.